A script that runs and calls tools from within its own code is the central idea behind one of the tool features on Claude Platform. Developers exploring it look at how the script is executed, how code invokes a tool, and when the approach pays off. This feature goes by the name Programmatic Tool Calling, often shortened to PTC.